**Bundle attachments versus Bundles in a removal**

Bundle attachments belong to the data that Claude Tag deletes when a Slack channel is removed, whereas the Bundles and their contents are left intact. The same removal deletes configuration that the Claude Tag API doesn't show, such as the channel's own lists of plugins, skills, and channel managers. Check the channel in claude.ai first, since nothing about a removal can be undone. The API is a beta for Claude Enterprise organizations only.